Adding a shared proxy egress range to a Claude IP allowlist lets in the proxy vendor's other customers too, so an egress address belongs on that allowlist only when it is dedicated to the organization. For the work across apps feature of the Claude for M365 add-in, adding such an address is the fallback. The first choice for an organization with IP allowlisting enabled is to reuse the egress that `claude.ai` and `api.anthropic.com` already take, such as their Zscaler app segment or Netskope steering policy, for `bridge.claudeusercontent.com`.